**Reply to a teammate: why your repository update was rejected**

Hi Marisol,

You wrote that your update to the Bundle's repository list failed, even though most of the entries were already there. This is what the Claude Tag API response you forwarded means. The API is in beta for Claude Enterprise organizations, and your request had the right header, `anthropic-beta: experimental-claude-tag-2026-10-21`.

The status was `400`, the value of `error.details.error_code` was `repository_not_available`, and the message read:

```text
an entry names nothing that Claude's GitHub App reaches in a GitHub organization connected in claude.ai; `details.repositories` lists each one
```

This is one of the repository errors. They all have status `400`, and they come from a request that includes an added entry. The word "added" has a precise meaning here: an entry is added if a current read of the Bundle doesn't have it in the same list. Your update sent three entries. A fresh read shows two of them in `repositories` already, so only `northwind/mobile-app` counts as added.

You don't have to work out the culprit by hand, because `error.details.repositories` names every entry that the App couldn't reach. For each one, please look in two places:

1. Open the GitHub organization's connection in claude.ai, and compare the entry with it.
2. Look at the installation of Claude's GitHub App, and see whether it reaches that repository.

The message combines both conditions, a connected GitHub organization and an App that reaches the entry, so check both before you send the list again.

Thanks,
Devon